**`search_result_index` spans the whole request**

`search_result_index` is a request-wide position, not a position within one message or one tool result. It appears in citations to `search_result` blocks, the content blocks that carry your retrieved documents in the Claude Messages API. The first such block anywhere in the request is 0, the next is 1, and counting continues in order of appearance through every message and every `tool_result`. The counter does not return to 0 when a new message or tool result begins.